A user-managed Google service account is a prerequisite for federating a Google Cloud workload to the Claude API with Workload Identity Federation (WIF). It must be attached to the workload, whether that runs on Cloud Run, Cloud Functions, App Engine, Compute Engine, or Google Kubernetes Engine (GKE). The Compute Engine default service account does not meet this requirement. The person doing the setup also needs permission in the Claude Console to create service accounts, federation issuers, and federation rules for the Anthropic organization.